Anthropic's case study on Bito listed three Claude capabilities that matched what Bito needed. The first was reasoning, which gives Bito Wingman, Bito's coding agent, its agentic capabilities. The second was context management, useful for moving through large codebases and files that depend on one another. The third was an approach to data protection under which no customer code is stored and no customer code is used for training models.